Farmers using an irrigation-planning agent asked to see what it is up to while it checks field after field. The developer's stopgap is a rotating set of canned phrases such as "Still working", which tell the grower nothing about the actual job.

Claude can supply the real notes. Progress updates, a beta feature of the Claude API, come back as readable text when a request sets the thinking `display` to `"updates"` and sends the beta header `thinking-display-updates-2026-08-18`. With the Python SDK on `claude-opus-5-6`:

```python
response = client.beta.messages.create(
    model="claude-opus-5-6",
    max_tokens=16000,
    betas=["thinking-display-updates-2026-08-18"],
    tools=tools,
    messages=messages,
    thinking={"type": "adaptive", "display": "updates"},
)
for block in response.content:
    if block.type == "thinking" and block.thinking:
        print(f"[update] {block.thinking}")
```

Under this setting, each `thinking` block that holds text is a progress update, so the app can put it where the canned phrases used to be.